A confidential client divides an on-device Sign in with Claude (beta) flow between the app and its back end. The app places the authorization values directly in the URL, since a pushed authorization request needs a client assertion (a short-lived JWT) that the app doesn't hold. Once the callback arrives, the app forwards the code, code verifier, `nonce`, and redirect URI to the back end. There, Steps 3 to 5 exchange the code, validate the ID token, and create or link the account. The session comes back in the response body, not as a cookie.